A film production office has agents assembling call sheets on Kubernetes, and several sessions began after the last backup. Their files haven't been copied yet. The backup is loaded into `<database>_restored`, and the operator wants to know the safe order for switching to it.

For self-hosted Claude Managed Agents, the Kubernetes swap has four steps in a fixed order:

1. Stop the dispatcher, which manages sandboxes, and end the sandbox pods, in each environment's namespace.
2. Stop the servers.
3. As a database administrator connected to `postgres`, rename `<database>` to `<database>_upgraded` and `<database>_restored` to `<database>`.
4. Connect to `<database>` as `<role>` and run `ANALYZE;`.

Everything must be stopped before the rename. Otherwise, sessions created since the backup can lose their files before the operator copies them. If a tool such as Argo CD manages the deployment, its automated sync goes off before step 1.